# How to test an advisor pairing on Claude Managed Agents before adopting it

An advisor is a second model that the executor, the model doing the task, can consult. Anthropic's runs of the Chartography chart-reading benchmark with a Claude Fable 5.1 advisor show which measurements such a test needs.

1. **Run the executor alone, several times.** Claude Opus 5.5 at `low` effort scored 70, 68 and 68 with no advisor. Those runs had server-side fallback off and a safety classifier judging every tool call.

2. **Repeat with the advisor configured and nothing else changed.** Under the same conditions, Opus 5.5 with the Fable 5.1 advisor scored 59, 63 and 63, below every solo run.

3. **Count the consultations.** Opus 5.5 at `low` called the advisor on 1 task out of 300. A low-effort Claude Opus 5 executor called it on 88% of tasks in each run. The rate differed that much between two executors, so measure it for yours.

4. **Run the advisor model alone.** Fable 5.1 at `high` averaged 80.0 on the implementation and platform settings used for Opus 5.5. At `medium`, in August 2026, it scored 67.5.

5. **Compare cost per task against that solo run.** The Opus 5 pairing, measured August 30, 2026, averaged 65.0 at $0.47 USD a chart. Its score matched Fable 5.1 alone at `medium` within run-to-run noise, yet it cost about 1.8 times as much.

If step 3 shows consults on most tasks, expect the stronger model alone to be cheaper. If it shows almost none, the advisor is barely contributing advice, and steps 1 and 2 tell you whether configuring it helped the score at all.